**Project settings disappeared after raising `--capacity` on a self-hosted runner**

*We raised `--capacity` above one, and now our multi-repo sessions ignore the repo's settings and MCP servers. Also `$CLAUDE_PROJECT_DIR` in our hook points somewhere odd. Bug?*

That's expected behavior in Claude Code self-hosted environments (public beta on Team and Enterprise plans). When the runner has a `--capacity` above one, or uses a `checkout` hook, a session with several repositories starts in a per-session directory that contains the checkouts.

Because project settings come from the starting directory, no repository's `.claude/settings.json` takes effect as project settings and no repository's `.mcp.json` loads. In a hook command, `$CLAUDE_PROJECT_DIR` is that per-session directory and not a checkout. Move hooks and permission rules that must always apply into `~/.claude/settings.json` on the runner host.